**When a Claude Code subagent stops rather than changing model**

A subagent in Claude Code 2.1.318 halts, rather than moving to a different model, under one configuration tied to flagged messages. Anthropic listed this among the changes in that release. The configuration is the value "Ask each time" selected for the setting named "Switch models when a message is flagged".